**Removing a user profile when a customer leaves**

The Claude API provides a Delete User Profile endpoint, listed among the beta endpoints of the API reference. It is called with the HTTP `DELETE` method on the path `/v1/user_profiles/{user_profile_id}`, and its job is to delete one user profile. A typical occasion is the moment an end customer closes their account.

The request identifies its target through a single path parameter. That parameter, `user_profile_id`, is a string containing the ID of the profile to delete. Profile IDs carry the prefix `uprof_`, as in `uprof_011CZkZCu8hGbp5mYRQgUmz9`. A call that deletes that particular profile therefore uses this method and path:

```
DELETE /v1/user_profiles/uprof_011CZkZCu8hGbp5mYRQgUmz9
```

Order matters here. An application should stop sending the profile's ID before it issues the delete. In an account-closure flow, the step that removes the ID from outgoing requests comes first, and the `DELETE` call follows it. The User profiles guide is the place that describes what happens once a profile has been deleted.

When the call succeeds, the endpoint returns an object of the type `BetaDeletedUserProfile`. The `Beta` prefix in that type name matches the endpoint's place in the beta part of the reference.